**Resuming yesterday's chat**

A user reopens a stored conversation, and the application reconstructs it before calling Claude Opus 5.5, a model with preserved thinking. When thinking blocks go back in that request, the reconstruction step deserves attention. It is a recognized source of trouble with its own dedicated fix, just as skipping empty-text thinking blocks is. The failure it can cause is a failed prefix check, the Claude API's comparison of the `system`, `tools`, and messages that precede each thinking block.